A control's `attestation` field, in Security posture results from Claude Platform's Compliance API, is not a yes-or-no flag. When it holds an object, that attestation may not be in effect, since the response also shows attestations that are not. When it is `null`, someone may still have attested. The field is `null` whenever `status` is `descriptive`, `not_applicable` or `not_evaluated`, and in certain other cases where the response leaves an attestation out.